When Claude Code's approval dialog for server-managed settings appears because of an environment variable, it names that variable, which shows the user precisely what the organization's policy is asking to set. Some variables prompt whatever value they hold, as long as it isn't empty. In sessions that ask for approval (for example, interactive ones using an API key or a Claude apps gateway sign-in), these include proxy variables, base-URL variables, `OTEL_EXPORTER_OTLP_ENDPOINT` and `CLAUDE_CODE_DISABLE_1M_CONTEXT`. Server-managed settings are offered on Claude for Teams and Claude for Enterprise plans.